**Q: Can someone show me what a basic config looks like for managing a Claude Tag Slack workspace with Terraform?**

The Anthropic Terraform provider documents this example for the `anthropic_beta_claude_tag_slack_workspace` resource:

```terraform
resource "anthropic_beta_claude_tag_slack_workspace" "example_beta_claude_tag_slack_workspace" {
  id = "slws_01Hq8TzW5mKc2YbX7vNd4RfJ"
  settings = {
    enabled      = true
    instructions = "Keep replies short."
  }
}
```

The pattern is a workspace ID plus a `settings` object. Here `id` is a sample identifier, so replace it with your own workspace's `slws_` identifier. Inside `settings`, `enabled = true` turns Claude on and `instructions` gives Claude the text "Keep replies short." This example leaves out `model`, `environment_id` and `guest_policy`, so applying it as written would have Terraform clear any values the workspace stores for them.